**Our batch pipeline mixes Sonnet, Haiku and older Opus models. I believed the 300k output beta was only for Claude Opus 5. True?**

That's too narrow. On the Message Batches API, the `output-300k-2026-03-24` beta header lifts the output limit to 300k tokens for nine models across three families:

- Opus: Claude Opus 5.5, Claude Opus 5, Claude Opus 4.8, Claude Opus 4.7 and Claude Opus 4.6
- Sonnet: Claude Sonnet 5.5, Claude Sonnet 5 and Claude Sonnet 4.6
- Haiku: Claude Haiku 5.5

Check each model in your pipeline against these exact versions. The 300k figure is a beta capability of the Message Batches API; on the synchronous Messages API, Claude Opus 5 and Claude Haiku 5.5 have a 128K max output.